A `/goal` check-in is Claude Code's request that Claude review background tasks that have kept a goal waiting, and it needs v2.1.234 or later. One route for a due check-in is the turn end: Claude Code delivers it when the next turn finishes with the background work still running. For a non-interactive session, no other route exists. A run like the following therefore receives check-ins only at turn ends:

```bash
claude -p "/goal CHANGELOG.md has an entry for every PR merged this week" --permission-mode auto
```